**My fingers are trained on Bash. Can I make Ctrl+W and the word-jump keys in the Claude Code prompt act the same way?**

Set `keybindingFlavor` to `"readline"`:

```json
{
  "keybindingFlavor": "readline"
}
```

Claude Code 2.1.238 (August 20, 2026) introduced this setting. With `"readline"`, Ctrl+W in the prompt deletes back to the previous whitespace, as Bash does. The default value, `"classic"`, was left unchanged, so you have to opt in.

A day later, version 2.1.239 (August 21, 2026) extended `"readline"` to the word keys. Alt+F and Ctrl/Option+→ stop at the end of the word, Alt+D deletes up to that point, Ctrl+Y pastes the deleted text back, and punctuation separates words.